**Why building a schema for every call is slow**

Code that assembles a fresh response schema for each Claude API request keeps presenting schemas that have to be compiled, and each new or modified one adds a one-time wait. A schema that goes unused can also lose its advantage, because the compiled version remains cached only for a period after it was last used. These delays come from schema compilation in structured outputs, the feature that enforces an output shape. The remedy is a fixed set of schemas and an unchanging tool set, reused across requests.